**We run Celigo flows in production. Which tools in the Celigo connector for Claude deal with flows, runs and errors?**

Five tools in the Celigo connector for Claude are named for flows, their runs or their errors. For flows themselves there is list_flows. Runs are covered by list_flow_runs and cancel_flow_run. For errors, the connector has list_flow_errors and get_flow_error_retry_data. Two related tools cover jobs and logs: list_current_jobs and list_execution_logs. All seven names appear in the Tools list of Celigo's Claude marketplace listing, which describes the connector as a way to build and manage automations across hundreds of apps.